A developer on a paid API account might send a prompt to Claude by mistake and then ask Anthropic to delete that one exchange. Such a request counts as ad hoc deletion, meaning on-demand removal of selected data after it has been submitted. Anthropic does not offer this to paying customers of the Anthropic API, which is one of its commercial products.